Before writing helper classes of his own, the developer of a birdwatching app checks whether Claude's Python SDK already has types for passing species notes back from a lookup tool as citable content.

It does. The `anthropic.types` module offers `SearchResultBlockParam` for a `search_result` block, `TextBlockParam` for the text inside it, `ToolResultBlockParam` for the tool's reply, and `MessageParam` for conversation messages. The list of search results is passed straight in as the tool result's `content`. In this code, `tool_use` is Claude's tool call block from the previous Messages API response.

```python
from anthropic.types import (
    MessageParam, TextBlockParam, SearchResultBlockParam, ToolResultBlockParam,
)

results = [SearchResultBlockParam(
    type="search_result",
    source="kb://species-heron",
    title="Grey Heron Notes",
    content=[TextBlockParam(type="text", text="Often seen standing in shallow water.")],
    citations={"enabled": True},
)]

reply: MessageParam = {"role": "user", "content": [
    ToolResultBlockParam(type="tool_result", tool_use_id=tool_use.id, content=results)
]}
```